**Q: "Members at 80%+ of cap," Claude Enterprise. Server or client?**

Client. The Spend Limits API offers no server-side filter for this ratio. Fetch rows from `GET /v1/organizations/spend_limits/effective`, and for each member with a positive cap, compute `period_to_date_spend / amount` in your own code. Flag the members whose result is at or above your threshold. The 80 percent figure is only an example, so pick what suits your organization.

As an illustration, a member with `amount` `"75000"` and `period_to_date_spend` `"60000"` has a ratio of 0.8 and gets flagged at that threshold. Leave the two special values out of the division: `null` is unlimited, and `"0"` (included usage only) counts as already at-limit.